Halfway through preparing @Claude for his team's rotation, a database administrator is pulled into a meeting, and the setup is left unfinished. He comes back expecting to repeat everything from the top. That is unnecessary with `oncall-init`, the one-time setup skill of the claude-tag-oncall plugin, which runs in a team's oncall / monitoring channel in Slack. Each step of the skill ends at a check, and that check is verified against the real artifact. An interrupted run therefore resumes at the first step whose check does not pass, instead of starting over. If the early steps still pass their checks, the run moves past them and picks up where the work is actually incomplete.